On a bare lab workstation with neither `node` nor `bun` installed, a developer improving a telescope-observation log summarizer needs each test case's score for a custom comparison page. On her laptop, she simply read those scores from a ready-made file.

That file is `trajectory/scores.tsv`. In the Claude API hillclimb workflow, the report builder that produces `report.html` writes it, and a custom results page normally takes its per-case scores from there after the builder has run. When no `node` or `bun` is available to run the builder, her script computes the scores the same way from `results.jsonl`. A case's mean is taken over its status-ok reps (the repetitions that finished with an ok status), and an overall mean is then taken over cases. On either machine the scores come from files and are never typed in.